**Q: My MCP client asked a server for its skills and got nothing back. So there's no way to fetch a skill's entry from it, right?**

An empty result doesn't mean that. SEP-2640, the MCP Skills Extension proposal (created 2026-04-23), lets servers with large, generated or otherwise unenumerable catalogs return an empty or partial listing. Its illustrative client-side Python wrappers show both routes to an entry:

```python
skills = await client.list_skills()
entry = await client.get_skill(
    "skill://acme/billing/refunds/SKILL.md")
```

`list_skills()` calls the `skills/list` method, handles pagination, and may come back empty. `get_skill()` calls `skills/get` with the URI of the skill's `SKILL.md`, and it works whether or not that skill appeared in the listing. If you already know the URI, ask for it directly. These wrapper names are examples from non-normative guidance for SDK maintainers.